If a Claude API prompt carries a freshly generated UUID near its start, the content following that UUID can't be reused from the cache on the next call. A random ID or a timestamp has the same effect. There are two fixes: drop the value from the prompt, or relocate it to the very end. This is how prompt caching design handles the class of inputs that change per request.